The `resources` parameter of `client.beta.sessions.create()` carries the memory and file mounts for a Claude Managed Agents session in Anthropic's Deal Desk workshop. A memory store entry is included when the Memory toggle in the "New Session" modal is on, and it is given read-only access. File entries are always included, one for each ID in `ids.files`, each with a `mount_path`. The two entry shapes are:

```ts
{ type: "memory_store", memory_store_id: ids.memoryStore, access: "read_only" }
{ type: "file", file_id, mount_path: "targets/0.csv" }
```